**Q: Our pre-flight estimate was written for Opus. We moved the job to Sonnet, and I figured the formula carries over unchanged. Does it?**

The structure carries over, but the number doesn't. The estimate is `input_tokens` from `count_tokens` times the model's per-token input price. For `claude-opus-5-6` at $4 per 1M tokens, the Python SDK code is:

```python
count_response = client.messages.count_tokens(
    model="claude-opus-5-6",
    messages=messages,
    system=system
)
estimated_input_cost = count_response.input_tokens * 0.000004  # $4/1M tokens
```

`0.000004` belongs to that model's price. For `claude-sonnet-5-6` at $2.00 per 1M input tokens, change the `model` argument and multiply by `0.000002`. With either model the result covers input only: output tokens, at $20.00 per 1M on Opus and $10.00 on Sonnet, are not included.